**Can I allowlist hostnames for sandbox outbound traffic? We have one EKS cluster and one GKE cluster.**

Only on GKE, and only if that cluster uses Dataplane V2. There, the `cma-sandboxes` Helm chart for Claude Managed Agents (beta) lets you set `egress.mode` to `fqdnGke`. Sandboxes are then limited to connections on port 443 to the hosts named in `egress.fqdnGke.hosts`.

Your Amazon EKS cluster has no such choice in the chart. On non-GKE clusters, and on GKE without Dataplane V2, the default egress mode is the only one available. That mode allows the public IPv4 internet and blocks private ranges, the cloud metadata server, and the addresses in `egress.clusterCIDRs`.